**I'm new to security. If big companies already have scanners that find vulnerabilities, why would they need something like Cogent?**

The Cogent case study on claude.com frames the problem as a gap between finding and fixing. Discovery generally works well at large enterprises, and scanners can surface thousands of findings every day. The difficulty comes afterward, when someone must decide which findings matter, who owns each fix and what the exact remediation steps are. Answering those questions means pulling data from scanners, endpoint detection tools, asset inventories, threat intelligence feeds and configuration databases, then piecing it together by hand. Because that work is slow and often inconsistent, high-severity vulnerabilities can stay open for days or weeks. Cogent builds Claude-based agents to automate it.